`fallbacks`, the field for server-side fallbacks, is accepted as a beta on Claude Models on Google Cloud (Anthropic managed). The beta includes the `"default"` form on Claude Sonnet 5.5:

```json
{
  "fallbacks": "default"
}
```

Write the calling code so that it can cope with a rejection. If the API refuses the field, remove it from the request and use the SDK's `BetaRefusalFallbackMiddleware` in its place.